**Glossary of terms for sending PDFs to Claude**

**`document` block.** The content block, marked `"type": "document"`, that delivers a PDF to Claude in a Messages API request.

**Source.** The `source` field of a `document` block, which says how Claude obtains the file. Three kinds exist: a URL, base64-encoded data placed in the request, and a `file_id`. The set open to a developer depends on the platform.

**`file_id`.** The identifier of a file uploaded to the Files API. A request cites it in place of the file's contents.

**`text/plain`.** The MIME type to give a .txt, .csv or .md file when uploading it to the Files API. After upload, such a file can be referenced by `file_id` in a `document` block with no conversion step.

**Page limit.** The largest number of PDF pages that one request may hold: 600, or 100 if the request's context window is under 1M tokens. It is measured over the entire payload, so several PDFs in one request share it.

**Dense PDF.** A file with many small-font pages, complex tables or heavy graphics. It can use up the context window while the page count is still within the limit.

**`organization_media_urls_disabled`.** The error code returned when a request references a PDF by URL after an organization admin has disabled that option in the Claude Console. Resending the PDF as base64 data or by `file_id` avoids it.

**ZDR.** Short for zero data retention. PDF support is ZDR eligible, and restrictions apply to Covered Models.